**Q: While tuning my Claude app for speed, I've been accepting any change whose quality score stays within noise of baseline. That's the standard, right?**

Only if nobody set a different one. "Within noise of baseline" is the general hill-climb loop's rule, but in a latency hill-climb the quality bar that the user set for the latency work takes precedence. The two standards are the same only when the user gave no bar at all. So if a bar was agreed, judge every faster configuration against it.

Two other parts of the latency work carry over into the loop as well: the tasks that it set aside, and its final re-run. Both still apply when you iterate round by round on the eval.